Connecting your own bucket doesn't guarantee that everything from a Claude Platform workspace lands in it. Until the bucket change has taken effect, Anthropic-managed storage might receive Sealed Safety Data. Separately, batches have their prompts and responses kept by Anthropic outside the bucket; organizations with Legacy Zero Data Retention (ZDR) see new batches refused instead. These two cases apply to workspaces that have Enterprise Frontier Safeguards (EFS) turned on.